**Briefing: the Claude in Chrome side panel becomes a Claude Cowork session**

*What happened.* On August 12, 2026, Anthropic announced that the side panel of Claude in Chrome, its browser extension, is now a Claude Cowork session. This is the same session that people use on desktop, web, and mobile for longer, multi-step work.

*What users get.* Three things follow from the change. Conversations held in the side panel are saved to the user's history. The user's skills and connectors work in the browser. A task that begins in a tab can be finished in the Claude desktop, web, and mobile apps.

*Why the browser matters.* Many everyday tools connect directly to Claude, but others do not. Anthropic names internal dashboards, legacy systems, and vendor portals as examples of the second group. Claude in Chrome lets Claude work in those apps through the browser.

*Who had it.* On the day of the announcement, the new side panel was available on Max and Team plans. It was rolling out to Pro users over the following weeks.

*What it did not cover.* As of August 12, 2026, Claude in Chrome did not yet run on other Chromium browsers or on mobile. A task could be finished in the mobile app, but the extension itself was not available there. Working with files on the user's computer, or with other applications, still required the Claude desktop app.